`break` belongs in two branches of a Java loop over a Claude Managed Agents event stream (Anthropic Java SDK, `client.beta()` namespace). One is `event.isSessionStatusTerminated()`. The other is `event.isSessionStatusIdle()`, and only when the idle event's stop reason is something other than `requires_action`, which would mean the session is waiting on the client. A `requires_action` idle and a session error both leave the loop running. The direct `for` over the stream needs Java SDK 3.3.0 or later.

```java
for (var event : stream) {
    if (event.isSessionStatusIdle()) {
        if (!event.asSessionStatusIdle().stopReason().isRequiresAction()) break;
    } else if (event.isSessionError()) {
        System.out.println("\n[Error]");
    } else if (event.isSessionStatusTerminated()) {
        break;
    }
}
```